**Exercise Set: Knowledge Base Prompts for Claude**

Retrieval grounds Claude's answers in a fixed set of information. These exercises use Anthropic's IT support example, whose knowledge base has two articles: "Reset Active Directory password" (id 1) and "Connect to VPN" (id 2).

**Exercises**

1. Write the XML shell that passes article 1 to Claude in a prompt.
2. Which article fits "Hey, I can't log into my email. I think I forgot my password."? Which fits "I'm working from home today. How do I access internal resources?"
3. How can a reader see which article a reply came from?
4. A teammate wants to drop the knowledge base and supply only a sample reply. What is lost?

**Solutions**

1. Use one `<entry>` for the article and put its numbered steps in `<content>`:

```xml
<kb><entry><id>1</id><title>Reset Active Directory password</title><content>...</content></entry></kb>
```

2. Claude wrote both questions itself in the example, and neither quotes a title. It sent the email question to the password reset article and the home-working question to the VPN article, preserving the order of the steps in each.

3. Require a reply template that has a slot for the entry:

```xml
<response>
  <kb_entry>Knowledge base entry used</kb_entry>
  <answer>Your response</answer>
</response>
```

Claude filled `<kb_entry>` with values such as "2: Connect to VPN".

4. The fixed information is lost. Constraining with examples, where the prompt contains a sample output, addresses how a reply looks. Retrieval addresses what the reply is based on, so one technique does not replace the other.